**Blocking an action when an MCP tool hook's call fails**

A Claude Code user may want an action stopped whenever the hook's own call fails. As of version 2.1.328, that behavior can be configured on hooks of the `mcp_tool` kind, matching what command and HTTP hooks offer. It is requested with the `onFailure` key and the value `"block"`:

```json
"onFailure": "block"
```

Once this is present on an `mcp_tool` hook, a failed call by that hook means the action is blocked.